`maven.compiler.release` is the property that sets the Java target in the `pom.xml` of the Claude API Java quickstart, and its value is 25. Beside it, `project.build.sourceEncoding` is set to `UTF-8`:

```xml
<properties>
  <maven.compiler.release>25</maven.compiler.release>
  <project.build.sourceEncoding>UTF-8</project.build.sourceEncoding>
</properties>
```

The Gradle build file for the same Anthropic Java SDK project also targets Java 25, but it does so through a toolchain whose `languageVersion` is `JavaLanguageVersion.of(25)`. Both settings match the requirement of a JDK at version 25 or later.